Before blocking out time on his calendar, an engineering manager wants to know what order a 45-minute session on agent forgetfulness will follow. The Code with Claude 2026 workshop "Agents that remember" moves through three stages. It opens with the problem, an amnesiac agent that loses everything between sessions. It then introduces CMA Memory, described as a live store, which gives a Claude Managed Agent a place to read and write across sessions. It ends with Dreaming, which consolidates past transcripts. The workshop writes the arc as "Problem (amnesiac agent) → CMA Memory (live store) → Dreaming (consolidate past transcripts)" and sums it up with the tagline "Goldfish to colleague in 45 minutes." The goldfish is the forgetful starting agent.